**The five keys of `style`**

The `style` object that a Claude Code mod passes to `$.theme.set` has five keys, each naming a part of the conversation in the Desktop app's Code tab (Claude Code v2.1.329 or later):

- `Text`: the words of your messages and Claude's replies, wherever `UserMessage` or `AssistantMessage` doesn't set the same property
- `Heading`: headings in Claude's replies, which otherwise use the reply's font
- `UserMessage`: your messages
- `AssistantMessage`: each block of text in Claude's replies
- `ToolUse`: a tool call's row